**Unscannable files: new plugin versus existing plugin**

Whether a plugin is already in the marketplace decides what happens to files that the content scan cannot check, in a Claude Enterprise organization with content scanning on. A newcomer is stored and then withheld from members because its scan finishes as `errored`. An update is skipped, provided the synchronization detects the problem, leaving the served version as it was. Neither outcome appears as an error beforehand, because marketplace validation in the Plugins API performs only a synchronization's opening checks and never runs the scan.